Two former colleagues meet for coffee. Tomás is building his first hardware product and keeps getting stuck on choices he would rather reason through with someone who has shipped one. Ingrid has spent twenty years in manufacturing operations, dislikes posting about herself, and wishes her experience were better known anyway.

SuperMe, a connector in the Claude marketplace, says in its listing that it addresses both positions. For someone like Tomás, SuperMe is "for builders who need to think it through with people who’ve done it before." For someone like Ingrid, who holds that experience, SuperMe presents itself as a way to let her work speak for itself, "turning what you know into reputation without self-promotion." The two audiences complement each other: one group brings problems, and the other has the experience those problems call for. These are SuperMe's own claims about whom it serves.